**Timeline: two writers edit one IP allowlist**

The Claude Admin API's beta endpoint `POST /v1/organizations/ip_allowlist` replaces an organization's whole list of allowed address ranges. It requires two fields: `ip_ranges`, the complete set the list should hold, and `ip_ranges_version`, the string from an earlier read that identifies the list you started from. The timeline shows what the version field prevents. V1 to V3 stand for real version strings.

| Step | Job A | Job B | Stored version |
| --- | --- | --- | --- |
| 1 | Reads `198.51.100.0/24` | Reads the same list | V1 |
| 2 | Writes it plus `203.0.113.0/24`, sending V1 | | V2 |
| 3 | | Writes its copy plus `2001:db8::/48`, sending V1, and gets 409 | V2 |
| 4 | | Reads again, then writes all three ranges, sending V2 | V3 |

Job B's first attempt lacked A's new range. Omitted ranges are removed, so accepting it would have undone A's work and could have blocked users or systems on that range. The 409 arises when two conditions hold together: the version is stale, and the request would change the stored list. Nothing is saved in that case.

Step 4 in the Python SDK rebuilds the payload from fresh data rather than pairing the old ranges with a new version:

```python
import anthropic

client = anthropic.Anthropic()

latest = client.beta.organization.ip_allowlist.retrieve()
result = client.beta.organization.ip_allowlist.update(
    ip_ranges=[*latest.ip_ranges, "2001:db8::/48"],
    ip_ranges_version=latest.ip_ranges_version,
)
```

No partial state needs cleaning up, since a request saves all of its changes or none. The response lists the ranges sorted as text, `198.51.100.0/24`, `2001:db8::/48`, `203.0.113.0/24`, with the new version.